The sample size calculation in Anthropic's clinical-trial-protocol skill (anthropics/healthcare repository) has three optional parameters, each with a default. Claude presents them to the user as follows:

```
Optional parameters (press Enter to use defaults):
- Alpha (Type I error rate): 0.05 (5%)
- Power: 0.80 (80%)
- Expected dropout rate: 0.15 (15%)

Would you like to customize these optional parameters? (Yes/No, default: No)
```

If the user chooses to customize, the skill tells Claude to ask for each parameter.